Kwame is a high school teacher learning to build with Claude over the summer. He wants to know how to measure whether his prompts work, but he isn't sure what to study first or what comes afterward.

The anthropics/courses GitHub repository holds five Anthropic courses, and Anthropic suggests completing them in this order:

1. Anthropic API fundamentals
2. Prompt engineering interactive tutorial
3. Real world prompting
4. Prompt evaluations
5. Tool use

Prompt evaluations, the course on writing production evaluations to measure prompt quality, is fourth. Following the suggestion, Kwame would first learn the essentials of the Claude SDK, such as getting an API key and streaming responses. Next come key prompting techniques, then how to incorporate them into complex, real world prompts. After Prompt evaluations, he would finish with Tool use, which teaches how to implement tool use in workflows with Claude.